The `dreaming-2026-04-21` beta header is required by the dream endpoints in Claude Managed Agents. Dreams are research preview asynchronous jobs that produce a reorganized memory store from an existing store and past session transcripts. The `managed-agents-2026-04-01` header, which session calls use, does not grant access to dreams on its own, so requests to dream endpoints must carry the dreaming header.